**Why a command-line test works without any hosting**

Priya, a backend developer, has written a small tool server and started it with `node server.mjs`. It prints that it is listening on `http://localhost:3000/mcp`. She assumes she must rent hosting before any Claude product can call it, and she'd rather check that it works first.

She doesn't need hosting for this step. Her program is an MCP server, meaning it gives Claude tools to call, and Claude Code, Anthropic's command-line coding tool, can reach it at a `localhost` address. Both run on her machine, so the local address resolves. From the project folder she registers it and checks the connection:

```bash
claude mcp add --transport http quickstart http://localhost:3000/mcp
claude mcp list
```

This only holds while Claude Code and the server share the same machine and the server keeps running in its terminal.